**Q: Reviewing a colleague's Terraform plan for revoking Anthropic's access to our EFS bucket on Google Cloud. What should a correct one look like?**

A: It must add and change nothing, and destroy only `google_storage_bucket_iam_member` resources. For Enterprise Frontier Safeguards (EFS, in beta) customer-owned storage, the command targets five grants and takes the values from your last apply:

```bash
terraform destroy \
  -target=google_storage_bucket_iam_member.object \
  -target=google_storage_bucket_iam_member.list \
  -target=google_storage_bucket_iam_member.bucket \
  -target=google_storage_bucket_iam_member.review_object \
  -target=google_storage_bucket_iam_member.review_bucket \
  -var "project_id=acme-claude-storage" \
  -var "project_number=123456789012" \
  -var "organization_id=8a3f2c1e-5b7d-4e9a-a1c6-2f4e8d0b7c35" \
  -var "bucket_name=acme-claude-retention" \
  -var "region=us-east5"
```

The values shown are examples. Before approving, check that your Anthropic account team has confirmed Anthropic stopped using the bucket, that no pipeline still applies the setup file, and that the file is still with its state. Without the file, Terraform plans to destroy everything still in the state.